Lukas, a platform engineer, asks Claude to run a research helper on Opus for one task. The helper comes up on Haiku. A week earlier he had installed an add-on from a colleague that steps in whenever a helper is started.

That add-on is a Claude Code mod, and the likely cause is its `agent.spawn` hook. Normally, when Claude starts a subagent, a specialized assistant working in its own context, the per-invocation `model` parameter that Claude passes comes first among the sources of a model. An installed mod changes this: if it sets a model in `agent.spawn`, Claude Code uses the mod's model in place of that parameter.

Lukas should check whether the hook sets a model. In Claude Code v2.1.242 or later, `/tasks` shows him which model the subagent is running on.